Whether an agent has subagents decides how you edit it before an older release replaces self-hosted Claude Managed Agents 0.20.0 through a redeploy. If it has them, set its `multiagent` type to `coordinator`. If it has none, delete `multiagent` altogether. Skipping the edit, which must happen with 0.20.0 still up, leads the old release to refuse the agent's sessions or drop its subagents. The agents concerned are those whose type is `multiagent_20261001`.